`skipAutoPermissionPrompt` is listed among Claude Code's permission settings, but it does nothing in Claude Code v2.1.353 and later. Its scope is user settings (`~/.claude/settings.json`) or managed settings, which are the settings that an organization deploys. If you run v2.1.353 or a newer version, setting this key has no effect on how Claude Code behaves.